**When the client and the upstream disagree**

Suppose developers point Claude Code at a company gateway using one API format, while the provider behind that gateway accepts another. The requests reaching the gateway are shaped by the client's format, so the gateway has to bridge the gap before it forwards them. This situation is called a format mismatch with the upstream, and it is the typical way a gateway deployment for Claude Code goes wrong. An operator configuring a gateway should compare the format clients speak with the format the upstream provider takes.